A loop links one bucket to five Claude workspaces for a language school's lesson-planning tools. Three succeed and two are refused, although the payloads match.

Anthropic can approve customer-owned storage for a whole organization or only for chosen workspaces. With Enterprise Frontier Safeguards (beta), an Admin API request that attaches External Storage to a workspace outside the approval returns a 400 error with `error.details.error_code` set to `grant_required`. Its message says that the workspace isn't approved to use External Storage and to contact the Anthropic account team. Nothing changes when this error is returned, so the two refused workspaces need no cleanup.

The code can also appear earlier, when a bucket is registered or activated. Those steps involve no workspace, so the message there is about the organization's approval rather than a workspace's.